**Q: What should I check before updating managed devices to Claude Desktop 18.19841.0? Our profile only has a few update and proxy keys.**

Look at what other sources set for the app-behavior keys that your profile leaves out. Check three places: the local configuration, your bootstrap server and the Enterprise Admin Console. Earlier versions treated most app-behavior keys (update policy, restart window, network proxy and similar) as one group, so a profile that set any of them made Claude Desktop ignore other sources for all of them. On 18.19841.0 or later, a value that was ignored before can apply from the first launch after the update. To stop every other source from changing a key, set that key in the profile.